If a property documented as a string arrives from the Claude API as something else, the value is still reachable in the Anthropic Java SDK. The underscore-prefixed method, `_id()` for example, returns the property as a raw `JsonField`. From there the application can try deserializing the value into a type of its own, written here as `MyClass`, and receive an `Optional<MyClass>`. The two methods that do this are `asUnknown()` followed by `convert(...)`.

```java
JsonField<String> id = message._id(); // message is a Message response

Optional<MyClass> myObject = id
    .asUnknown()
    .map(value -> value.convert(MyClass.class));
```